A new federation rule comes from a POST request in the Claude API, and the list of an organization's federation rules comes from a GET request. Both go to `/v1/organizations/federation_rules`, with no rule ID in the path, and both need an OAuth access token scoped `org:admin` instead of an Admin API key. Their names in the beta organization reference are Create Federation Rule and List Federation Rules.